If Claude Code shows the workspace trust prompt on every launch from the home directory, that is expected behavior. Accepting trust there lasts for one session and is never written to disk, and there is no setting that changes this. The fix is to start Claude Code from a project subdirectory instead, where trust acceptance is saved for each directory.